**Q: `sra_geo_fetch.py samplesheet` just writes a CSV, and I have to work out the genome and the Nextflow command by myself afterwards, don't I?**

A: It does more than write the file. In the nextflow-development skill of Anthropic's bio-research plugin, the `samplesheet` command has three outputs. It creates the samplesheet (the CSV given to the pipeline through `--input`) in the format required by the target nf-core pipeline. It displays a suggested genome reference. It also shows a suggested nf-core command. The skill's GEO/SRA acquisition guide gives this example output:

```
Suggested command:
   nextflow run nf-core/rnaseq \
       --input samplesheet.csv \
       --outdir results \
       --genome R64-1-1 \
       -profile docker
```

The genome and the command are suggestions, and the guide has you review and confirm them before running the pipeline.